**Q: "Build onboarding wizard" counts as a solid goal for a PRD under write-spec's rules, doesn't it? It's concrete.**

It doesn't. The write-spec skill in Anthropic's product-management plugin (anthropics/knowledge-work-plugins) uses that exact phrase as its example of an output, and it says goals should be outcomes instead, such as "reduce time to first value by 50%". A product requirements document (PRD) should list 3-5 specific, measurable goals, and each should answer the question "How will we know this succeeded?" The skill also asks that user goals (what users get) be distinguished from business goals (what the company gets).